**One of my users clicks to connect a managed MCP server in Claude Desktop and just gets "Connection to server failed. You can try again." No browser window ever opens. What's going on?**

Check `main.log` on that user's device. If it contains an HTML block page from your network, a firewall or secure web gateway stopped the request to the MCP server before sign-in began. Claude Desktop 5.1231.0 or later can instead show "Couldn't connect to {server}. Try again later. If it keeps failing, ask your IT admin whether a firewall or proxy is blocking MCP traffic." Forward the block page to your network team and ask them to allow MCP traffic to the server's host. Once they have, the user signs in to the server again.